# Design note: how Claude Desktop presented choices after the June 2026 releases

Several Claude Desktop changes in June 2026 dealt with choosing among options: models, answers and artifacts.

**Models in the picker.** In Code, v1.13576.0 (2026-06-16) gave the model picker two levels. The three headline models stayed on top, and "More models" held older models and context-size variants. Every model gained a capability description. Currently unavailable models were shown as disabled, so they no longer failed when selected. v1.14271.0 (2026-06-18) continued this approach by making restricted models non-selectable with an explanatory badge, and by reflecting the default model the organization allows.

**Models behind shortcuts.** On third-party (3P) deployments, a tier shortcut like opus or sonnet could resolve to a canonical name that the provider may not route. v1.13576.0 addressed this in managed configuration: entries in `inferenceModels` gained `anthropicFamilyTier` and `isFamilyDefault`. Once an administrator tags each model with the Claude tier it stands in for, a shortcut leads to a configured model ID.

**Answers to Claude's questions.** For multiple-choice questions from Claude in Code, v1.15200.0 (2026-06-23) added an inline card. The user works through the questions one by one, and the selections are submitted together as one reply.

**Artifacts and sessions.** v1.13576.0 gathered chat, Code and Cowork artifacts into a single searchable Artifacts view with a "Filter by" control for source and a "New artifact" menu. Inside a Code session, the artifact panel's title dropdown switched among published artifacts. The panel also showed the last update, offered a copyable share link, and put open, share and delete in the overflow menu. For tidying lists, v1.15200.0 let users delete Cowork sessions from the sidebar, recents and Spaces views.